A generalist on an investment committee is asked to weigh in on a utility, an industry he rarely follows. He wants to know what is helping or hurting the whole industry, not only this one company.

The fifth Phase 4 search in the `earnings-preview-single` skill supplies that context. The skill belongs to the S&P Global plugin in Anthropic's anthropics/financial-services repository. Unlike the skill's four other Kensho Grounding `search` queries, this one is built on the company's industry rather than its ticker:

```
[company industry/sector] sector outlook trends
```

Claude is told to record sector-level tailwinds and headwinds (forces working for and against the sector), macro data and competitive dynamics. It appends the findings to `/tmp/earnings-preview/kensho-findings.txt` immediately, where `sector` is one of the five available categories for an entry.